Sending Claude a screenshot or an application window from any Mac app depends on the Screen recording permission, and dictating a message depends on Speech recognition (macOS 14+ only). The feature's functionality in general calls for the Accessibility permission. System Settings > Privacy & Security is the place to check or adjust each one. Together they are the macOS permissions needed by quick entry in Claude Desktop.